**Measured effect of the turn-scoped progress reminder**

The turn-scoped progress reminder is a system message, lasting until the next user message, that a Claude API application sends after an agent has made several silent tool-calling steps. The pattern is in beta. Anthropic tested it on Claude Opus 5.5 and found that it roughly halved the share of coding tasks with a long silent stretch. Cost did not change measurably in that testing.